**Q: Async tool result plus a new user question, same turn, on a message thread. What order?**

Result first. In the message threads beta of the Claude Messages API, a continue request (`"thread": {"type": "continue", ...}`) sends only the messages added since the previous response. A late result, meaning the output of an async tool call that finished after the conversation moved on, has two placement rules there. It belongs in the first message of the continue request's `messages`, not a later one. Inside that message, it must come ahead of any text. For your case, build the first message with the late result at the top, then put the user's question after it.